**Can our alerting get a push both when Claude loses use of our encryption key and when it's working again?**

On the Claude API, yes, through organization webhooks, which are in beta. An organization that has them can get one event after someone disables a customer-managed encryption key (CMEK) or removes Anthropic's access to it, and a second event when the key works again. That pair can open and close an alert. Don't make it your sole signal, though, because there are cases where an encryption key event might not arrive. Watching for the Messages API's 400 error with the code `cmek_key_disabled` gives you another indication that a workspace's key is disabled.